**Question: If I hand-roll the retry after a Claude API refusal, won't I pay to write my prompt cache twice?**

You can avoid that by redeeming fallback credit. When you write your own retry on another model, redeeming the credit spares you from paying for a second cache write. That step is yours to handle, along with writing the retry code itself.

A custom retry is the right choice when you need logic of your own after a refusal (a response with `stop_reason` set to `"refusal"`). If you don't need custom logic, two built-in approaches exist, both in beta: server-side fallback, which retries inside one request, and client-side fallback, which is one setting on the SDK client. With Resumable Messages turned on, a resume token replaces the fallback credit token.